A platform lead named Omar just gained a new senior reviewer, Sofia, and wants her to be able to close review findings herself. She already resolved a thread on an open pull request, but the **Claude Approvals** check didn't pass.

In Claude Approvals, the GitHub check that reports who still has to approve, the policy's `findings` key holds the list of people who can close a finding by resolving its thread. To add or change that list, Omar follows this order:

1. Edit the `findings` key in the policy to name Sofia, and merge the change.
2. Wait five minutes after the merge.
3. Reopen the thread if it's still resolved.
4. Have someone on the list, now including Sofia, resolve it.

If the check still doesn't pass after those steps, pushing a fix is the remaining way forward.